Customers of a garden-design research app wait too long for plant reports, so its developer asks what making the model work less hard would buy. The control is effort, which is chosen for each request on the Claude Platform. Anthropic lowered a single Claude Opus 5.5 agent from `medium`, the model's default, to `low` and measured three task sets:

- DRACO, a deep-research benchmark: the typical task took 84% less time, and the score fell 13.3 points.
- Humanity's Last Exam, expert-written questions with exact answers: 30% less time for 3.4 points.
- An internal set of 70 research-level physics problems: 47% less time for 14.0 points.

The exchange rate varied widely with the kind of work. Among the three, the research benchmark gained the most speed, while the physics set lost the most score.